**Will an older `@anthropic-ai/google-cloud-sdk` just share my upgraded `@anthropic-ai/sdk` 1.0.0?** I assumed TypeScript add-on packages use whatever core version is installed.

**Answer:** It won't share it. Releases of that package before v1 require a version of `@anthropic-ai/sdk` below 1, so your package manager satisfies them by installing a second, older copy of the core SDK. Its v1 release needs v1 of `@anthropic-ai/sdk`, so upgrading both together avoids the duplicate.

The same pairing holds for `@anthropic-ai/bedrock-sdk`, `@anthropic-ai/vertex-sdk`, `@anthropic-ai/foundry-sdk` and `@anthropic-ai/aws-sdk`. When you move to 1.0.0 for Claude API version `2026-10-21`, take whichever of these you use to v1 at the same time. Calls to models numbered 4.6 or lower on Amazon Bedrock are the exception and stay on their current SDK version.